The `--worktree` flag in Claude Code accepts a pull request number written with a leading `#` and creates a git worktree, a separate working directory, from that pull request. Put the argument in quotes, since an unquoted `#` can be read by your shell as the beginning of a comment. For pull request 1234 the command is:

```bash
claude --worktree "#1234"
```